**Q: A teammate wrote `tool_search_tool_bm25` with no date. Typo? He also says BM25 replaced the regex one.**

The undated name is valid, but he's wrong about the replacement. On the Claude API, the tool search tool accepts two undated aliases as `type` values, `tool_search_tool_regex` and `tool_search_tool_bm25`, and each resolves to the latest dated version. The dated forms are `tool_search_tool_regex_20251119` and `tool_search_tool_bm25_20251119`, which you can write out when you want to name a specific version.

Regex and BM25 are variants: two search algorithms that were released together, which is why they share a date. Neither supersedes the other. Both are server tools that run on Anthropic's infrastructure, and neither needs a beta header.